**Where Claude Code extensions attach**

For each task, Claude Code has Claude gather context, act, verify the results, and repeat until finished, a cycle called the agentic loop. The particular phases of that cycle are where most ways of extending Claude Code connect. The features that attach like this are extension points, and they include hooks, skills, and MCP.